**Taking a target off a Claude Tag bundle**

Removal of a target from a Claude Tag bundle is a DELETE request on /v1/organizations/claude_tag/bundles/{bundle_id}/targets/{target_id}. What the Anthropic TypeScript SDK hands back for it is a `BetaClaudeTagDeletedBundleTarget`. To make the request, pass the ID of the target being removed, then a parameters object, to the beta `delete` method on `bundles.targets`:

```ts
client.beta.organization.claudeTag.bundles.targets.delete(targetID, { ...params })
```